# Decision guide: which `installed_plugins.json` note needs action?

`claude plugin list` can print three different notes about `installed_plugins.json`, the file in which Claude Code records plugin installs. They differ in what was wrong and in what Claude Code did about it.

| Note | What was wrong | What Claude Code did |
|---|---|---|
| `installed_plugins.json holds a record under "<id>" that this version of Claude Code cannot read` | The record is valid JSON under a valid plugin id, but its fields don't parse for this version. Most likely another version wrote it, perhaps a newer one. | It doesn't rewrite the file while the record is there, so the record survives. |
| `installed_plugins.json could not be read and was rebuilt` | The file isn't valid JSON or isn't a list of plugins, so it can't say what you installed. | It kept the old file as `installed_plugins.unreadable.<date>.<hash>.kept`. |
| `install records under names that no version of Claude Code can use were removed from installed_plugins.json` | A record sat under a key that isn't a valid plugin id. | It copied such records to `installed_plugins.set-aside.<date>.<hash>.json`, dropped them from the list, and loads the rest normally. |

**Unreadable record:** act, beginning with `claude update`.

**Rebuilt file:** act if plugins are missing, by reinstalling them. The note gives the path of the `.kept` file and is printed for as long as that file sits beside `installed_plugins.json`.

**Set-aside records:** do nothing. The note itself ends `Nothing needs doing about these copies.` Claude Code never reads the copies back, and they age out on the schedule of the `cleanupPeriodDays` setting. Seeing the note again is not a new failure, since it is printed for as long as a copy remains beside the file.